**Q: Quick sanity check from someone who has built a few APIs but no MCP servers: whatever my tool returns isn't just seen by Claude, it ends up visible to the user too, doesn't it?**

It does. The security reference of the `build-mcpb` skill, in Anthropic's `mcp-server-dev` plugin, states that tool results flow into the chat transcript. Anything a tool returns can be seen by the user, and it can also be seen in any log export.

The instruction that follows is to redact before returning, so your tool handler strips sensitive data out of the result first. The same reference says config secrets, which the host delivers via env var, should not be included in tool results at all.